**Q: ssh wrapper on Windows for Claude Desktop: batch file or PowerShell?**

A: Neither works. On Windows, an `ssh` wrapper that Claude Desktop uses for SSH remote sessions must be an `.exe` file. Claude Desktop doesn't run a wrapper that is a `.bat`, `.cmd`, or `.ps1` file. The requirement is the same whether the wrapper is placed first on the user's `PATH` or named in `sshClientPath`, the setting that pins the `ssh` program by its absolute path. If your wrapper logic currently lives in a batch or PowerShell script, it has to be delivered as an `.exe` program before Claude Desktop will run it.